**Documenting scenarios and errors in a skill**

To show how a Claude skill handles a typical request, an author records what the user says, the actions taken and the result. For failures, the author writes down the error message along with a "Cause" line explaining why it happens and a "Solution" line explaining how to fix it. These two entry formats belong, respectively, under the Examples and Troubleshooting headings of the SKILL.md template recommended by Anthropic's "The Complete Guide to Building Skills for Claude", and further entries of each kind can be added as needed.